**Batch tool**

A batch tool is a meta-tool, meaning a tool that operates on other tools. As described in a Claude Cookbook recipe published March 5, 2025, its only job is to wrap several invocations of the other tools in a Claude API request. The application's own code unpacks those invocations and executes them together. The pattern makes batching explicit and is designed to discourage the back and forth in which Claude calls tools one at a time, paying a round trip for each.